**What are my choices for germline variant callers in nf-core/sarek, and is there anything special about running DeepVariant on a graphics card?**

The sarek 3.7.1 reference in Anthropic's Bio-Research plugin lists four germline callers that can be named in the `--tools` parameter:

- `haplotypecaller`: GATK HaplotypeCaller
- `freebayes`: FreeBayes
- `deepvariant`: DeepVariant
- `strelka`: Strelka2 germline

For DeepVariant the GPU is optional, so the caller does not depend on having one. If you do want to run it on a GPU, the reference's troubleshooting advice is to ensure that the NVIDIA Docker runtime is configured.